Memory store archiving in Claude Managed Agents blocks writes to the store, and the block is permanent because no unarchive operation exists. It has two consequences. A session created afterwards cannot reference the archived store. A session that was already running carries on with its work, but whatever it writes no longer reaches the store. A production memory store should therefore not be archived as cleanup, only on the user's explicit request.